Owen, an Owner at a medical billing company, left **Cloud sessions** off after the unified HIPAA configuration was applied to his Claude Enterprise organization. He assumed that this stopped all unattended work in the cloud, then learned that a developer's nightly job had run anyway.

Cloud scheduled tasks have a separate switch: the **Scheduled tasks** toggle at **Organization settings > Capabilities > Automation**. While it is on, developers' cloud scheduled tasks run, even with **Cloud sessions** off. Since Owen doesn't want them, he makes sure that the toggle is off.

Should he want cloud scheduled tasks later, he turns the toggle on and expects some catch-up. Any task that came due while the toggle was off runs once, anywhere from seconds to about an hour after it is turned on.